**Anthropic Python SDK: I want live fragments of a tool's input and the finished input afterwards. Can one request give me both?**

Yes, with fine-grained tool streaming, which sends tool input without server-side buffering. Put `"eager_input_streaming": True` beside `name`, `description` and `input_schema`. Read `event.partial_json` on `input_json` events, then call `stream.get_final_message()` and take `block.input` from its `tool_use` blocks.

```python
client = anthropic.Anthropic()

with client.messages.stream(
    max_tokens=65536,
    model="claude-opus-5-6",
    tools=[{
        "name": "save_note",
        "description": "Save a note",
        "eager_input_streaming": True,
        "input_schema": {
            "type": "object",
            "properties": {"text": {"type": "string"}},
            "required": ["text"],
        },
    }],
    messages=[{"role": "user", "content": "Save a long note about tides."}],
) as stream:
    for event in stream:
        if event.type == "input_json":
            print(event.partial_json, end="", flush=True)
    final_message = stream.get_final_message()

for block in final_message.content:
    if block.type == "tool_use":
        print(block.input)
```

The API doesn't validate this input, so it may be partial or invalid JSON, and a `max_tokens` stop can cut a parameter short.